In a Java service that streams cover-letter drafts to job seekers, the backup Claude model was given a few settings of its own. Testing showed the switch to the backup happening, but those extra settings had no effect.

This is how client-side fallback behaves in a stream. The feature, in beta on Claude Platform, is SDK middleware that retries a refused request using a list of fallback entries, each naming a model and optionally other settings. When the request streams, the Java SDK applies just two fields from an entry: `model` and `speed`. The TypeScript, C# and Ruby SDKs have the same limit.

Any other value has two possible routes. It can be set on the request itself, or streaming can be turned off for that request. Since live text matters for this product, the team moved the settings onto the request.